**Finding where thinking is configured in unfamiliar code**

Someone inherits a codebase that calls the Claude API and wants to learn how Claude's thinking has been set up. The term to search for is the field name `thinking`, since that field holds the configuration. After finding it, the new maintainer should also note which Claude model each call uses. Claude Platform specifies what is done with every value of the field on a model-by-model basis, so the value has to be read together with the model.